Three lines is the most a comment on a non-public symbol may run in the Anthropic SDK for Ruby before a reviewer flags it. Comments that merely repeat what the code already says are flagged too. In both cases the finding is reported at the Important level, as directed by REVIEW.md in the GitHub repository anthropics/anthropic-sdk-ruby.